After a settlement call, a case manager wants to update a file in Filevine, and she also has a question about what one of the case's documents says. She asks a colleague whether the link between Claude and Filevine's AI assistant can handle both jobs.

Only the question can go through it. The LOIS connector for Claude, which connects to Filevine's legal AI assistant LOIS, is read only and cannot change anything in Filevine. Its purpose is to answer questions about the documents in one Filevine matter, with answers drawn from those documents.

So the case manager can ask her document question from inside Claude, provided she has a Filevine account with the LOIS product. The update to the file has to be made some other way, because nothing done through the connector alters Filevine.